**Questions and answers: named variants in the `anthropic_beta_bedrock_agent` schema**

The `anthropic_beta_bedrock_agent` data source belongs to the Anthropic Terraform provider, currently a public beta, and represents a Managed Agents agent on Amazon Bedrock. Several read-only blocks under `tools.agent_toolset_20260401.configs` consist of a small set of named nested attributes.

*What does the `write` tool config expose?*
It exposes two read-only attributes. One is `enabled`, a boolean. The other is `permission_policy`, the permission policy for tool execution.

*Which attributes sit inside a permission policy?*
For the `write` config and for the `web_search` config alike, `permission_policy` contains `always_allow`, `always_ask` and `auto`. All three are read-only nested attributes.

*How does the schema show whether links in user messages can be fetched?*
The block `web_fetch.url_sources.user_input` states whether URLs in the text of user messages may be fetched. Its only variants are `all` and `none`.

*Does `server_tool_results` have the same two variants?*
It has more. `web_fetch.url_sources.server_tool_results`, which governs URLs from the results of the `web_search` and `web_fetch` tools, adds `except` and `only` to `all` and `none`. Those two extra variants carry tool lists, which `user_input` lacks.

*What does the `except` list mean?*
The `tools` list in `server_tool_results.except` names the tools whose results do not contribute URLs that may be fetched. It holds from 1 to 128 entries, and every entry has a different name.

*Can `except` be empty to exclude nothing?*
No, because an empty list is rejected. The way to leave out no tool's results is to use "all".